**Q: Claude Code in VS Code sometimes sits there working for a while. How can I tell whether it's thinking or something is stuck?**

Read the working line, if you use the new look of Claude Code in VS Code. Claude Code 2.1.334, released December 1, 2026, improved that line to show the elapsed time. It also began naming what was going on in these cases:

- Claude was thinking.
- Claude Code was starting.
- A slow Stop hook was running.
- The server was overloaded.
- The server was silent.

With those messages, a long wait caused by Claude thinking reads differently from one caused by a slow Stop hook or by the server. The improvement was reported for the new look specifically.